**Credit details under Settings > Billing in the Claude Console**

The Settings > Billing page of a linked Claude Console organization lists credits with two details apiece: the amount and the expiry date. This holds for all credits shown there, including the monthly API credits offered for Claude Max, Ultra, and Team plans. The linked organization is the Console organization connected to the subscriber's Claude plan.